A draft ticket from a music-lesson scheduling startup contains a screenshot, a timestamp and one request ID. The team's assistant resends refused requests to another Claude model, the discount on those retries isn't working, and comparing the two requests in-house turned up nothing.

The ticket concerns fallback credit, a beta on Claude Platform enabled with the `fallback-credit-2026-07-01` header. It lets a request that one model refused be retried on another model, with a token from the refusal, without paying to cache the conversation twice. Two calls are involved, and a support request should identify both.

Send support the request ID of the refusal and the request ID of the retry. The startup's draft has only the retry's ID, so the team should find the refusal's ID as well, and change its logging to save both IDs together for every retry.